The session transcript in Claude Tag is the record, kept on Anthropic's side, of everything Claude read and said in a Slack thread. It is part of what makes a thread durable: the thread stays in Slack, the transcript holds the exchange, and the session can pick up where it left off whenever someone replies. That continuity lasts for as long as the session is kept. Deleting individual messages, or the entire thread, in Slack does not remove them from the transcript.